**I'm adding a CI check for our Agent Skills' frontmatter. What length limits should it enforce? Also, one author likes wrapping text in `<usage>` tags.**

For the YAML frontmatter of `SKILL.md`, the file every Agent Skill for Claude requires, check these:

- `name`: at most 64 characters, with no XML tags.
- `description`: non-empty, at most 1,024 characters, with no XML tags.

A 70-character `name` is over the limit, and so is a 1,100-character `description`. An empty `description` fails as well. Your author's `<usage>` tags can't appear in either field, so have the check reject them there. Since you're writing a linter anyway, add the other `name` rules: only lowercase letters, numbers, and hyphens, and neither of the reserved words `anthropic` or `claude`.